The `speed` field is all that Claude Opus 5.5 needs for fast mode on Claude Models on Google Cloud (Anthropic managed), the Google Cloud platform operated by Anthropic. Add it to a plain Messages request with the value `"fast"`:

```json
{
  "speed": "fast"
}
```

No beta flag accompanies it. In particular, `fast-mode-2026-02-01` stays out of the request.